The `anthropic_federation_rule_workspace` resource of the Anthropic Terraform provider (public beta) takes two required arguments, both of type String. `federation_rule_id` is the ID of the federation rule. `workspace_id` is the tagged ID of the workspace to enable that rule for. Neither argument can be updated in place: changing either value replaces the resource, meaning Terraform destroys it and creates it again.

```terraform
resource "anthropic_federation_rule_workspace" "example_federation_rule_workspace" {
  federation_rule_id = anthropic_federation_rule.example_federation_rule.id
  workspace_id       = "wrkspc_01AbCdEfGhJkLmNpQrStUvWx"
}
```